**Why are there stale locks after a Managed Agents script ends?**

*I keep finding lock files and half-written output in my Claude Managed Agents cloud environment (beta, async tools). The commands have cleanup steps. Why didn't those run?*

A likely cause is that a script was ended in the middle of a command. When the agent ends one of its scripts, the server also terminates the command that the script is running, along with any background processes that command launched. The command gets no opportunity to clean up, so locks and incomplete files can remain.

The memory limit produces the same result. If the thread's open scripts together exceed it and the server ends a script, that script's running command and the command's background processes are ended in this way too.